Calling the same subagent more than once is allowed for the primary thread's agent in a Claude Managed Agents (beta) multiagent session. If that agent calls three copies of one subagent, for example, the copies work in separate session threads. All of those threads are associated with a single `agent`, because they come from one subagent.